An output file that holds no HTTP trace, even though the `ant` command ran in debug mode, points to the wrong stream being saved. A process has standard output and standard error as separate streams, and `>` in the shell collects only the first. The `ant` CLI for the Claude API prints the request and response on the second, stderr, whenever `--debug` is given. The command below sends each stream to its own file.

```bash
ant --debug models list > models.txt 2> debug.txt
```